**The Fusion connector wrapper and the CAM product**

The Fusion connector's wrapper crashes when the active product is CAM, as recorded in the CAD adapter reference of the Claude for Manufacturing plugin. The reference's workaround is to make every call with the Design workspace active and to switch to Manufacture inside the script. Once a crash has happened, workspace sync is lost until a person clicks a workspace tab, and the reference says to ask them to do so.